**Scheduled deployments on Claude Platform on AWS**

Scheduled deployments, a feature of Claude Managed Agents, became available on Claude Platform on AWS on October 14, 2026. From that date, developers who reach Claude through Claude Platform on AWS can use scheduled deployments with their Managed Agents there. The platform named in this release is Claude Platform on AWS, which is a separate offering from Claude in Amazon Bedrock.